The primary owner of a Claude Enterprise organization creates the scoped Admin API key that Plugins API calls use. On this Enterprise Admin API key, the `read:plugins` scope is accepted by `GET` endpoints, and the `write:plugins` scope is accepted by `POST` and `DELETE` endpoints; some endpoints accept other scopes as well. The Plugins API is not available to Claude Platform (Claude Console) organizations or to organizations with HIPAA readiness enabled.